**Q: No connectors at all. Can I still get a recurring report pack?**

Yes. The report-pack skill in Anthropic's Small Business plugin covers the case where an owner has not connected any tools, and there the CSV path is the pack. It tells Claude to ask the owner once for the CSV export, run the identical report from that file, and keep the cadence, meaning the recurring schedule such as every Monday morning. Working from a file does not change which report is run, and the schedule continues just as it would for an owner with connected data sources.